The international-expansion skill, in Anthropic's claude-for-legal employment-legal plugin, says it leaves two tasks to people. It does not make the EOR vs. entity decision, meaning the choice between hiring through an employer of record and setting up a local entity; it frames that decision for the right decision-makers. It also does not draft the local employment agreement, and instead flags that outside counsel must do this.